**Memory Across Sessions in Claude Managed Agents**

A session in Claude Managed Agents starts without the knowledge its agent gathered in earlier sessions. If an agent worked out a user's preferred report layout on Monday, a new session on Tuesday has no view of that discovery by default. Memory stores, a public beta feature, close this gap. A memory store is a collection of small text documents that belongs to a workspace and outlasts any single session.

The agent needs no special memory tool to use one. A developer lists the store in the session's `resources[]` array, and the platform mounts it inside the session's container as a filesystem directory. A note in the system prompt informs the agent that the mount exists, and from then on the agent reads and writes there with its ordinary file tools.

Three kinds of object make up the feature, each nested in the one above it:

| Level | ID prefix | Belongs to |
| --- | --- | --- |
| Memory store | `memstore_...` | A workspace |
| Memory | `mem_...` | A store |
| Memory version | `memver_...` | A memory |

A memory is a single text file, located by its `path`, and it can hold no more than 100KB. Because of that ceiling, many small files are the preferred layout. A memory version is an immutable snapshot recorded each time a memory is mutated, and its `operation` field says whether the memory was `created`, `modified` or `deleted`. Taken together, the versions form an audit trail and make point-in-time rollback and redaction possible.